**Where the agent's brief and guidance are stored**

The full specification of the Canopy app, called the "brief," is `BUILD_PLAN.md`. It shares the project-specific `canopy/` folder with `EXAMPLE_TEST.txt` (test patterns to follow), a Canopy `DEBUGGING_GUIDE.md` and a `system_prompt.txt` of Canopy additions. One level up are the base `system_prompt.txt` used for all projects, general debugging guidance in another `DEBUGGING_GUIDE.md`, and UI design anti-patterns in `FRONTEND_AESTHETICS_GUIDE.md`. All of it forms `prompts/`, which anthropics/riv2025-long-horizon-coding-agent-demo bakes into its Docker image when the image is built.